**Q: I'm working through Anthropic's "Picking the Right Model" workshop. What is the main thing the harness design checks are trying to catch?**

Conflation. The workshop, from the Code with Claude conference, ships a Claude Code skill called eval-audit-and-sweep, and its Phase 1 audit checklist (`references/audit.md`) has a group of harness design checks. They cover the code that sets up, runs and records each eval trial, meaning everything around the model call. Conflation happens whenever a non-model artifact lands in the same column as a genuine model result. The checklist's examples are an infra error, a truncated response, a broken tool and a retry delay. When that mixing occurs, the eval attributes to the model something that actually belongs to the plumbing.